Before a board meeting, the treasurer of a youth soccer club stares at a wall of monthly spending figures. He wants a picture of the trend and a color warning on lines that went over.

His data is in Claude Sheets, the spreadsheet built into Claude, in beta on Pro, Max, Ultra, Team, and Enterprise plans. For the chart, he selects cells with numbers, chooses "Insert chart" in the toolbar (or right-clicks and selects "Make chart"), and picks a chart type. Alternatively, he selects "Insert chart," describes what he wants, and selects "Make this chart."

For the warnings, he selects cells and chooses "Conditional formatting," which colors cells by a rule, from the toolbar or right-click menu. He can type a rule like "red if over budget" and select "Write rules." Work done by Claude counts toward usage limits.